**We already have AGENTS.md. Must I duplicate it as CLAUDE.md?**

*A teammate says Claude Code only ever reads CLAUDE.md.*

That's out of date. Claude Code can load a project's AGENTS.md files, the markdown instructions written for AI coding agents, in place of CLAUDE.md. If the repository has an `AGENTS.md` and no CLAUDE.md, Claude uses it as the project instructions. Reading it directly requires Claude Code v2.1.277 or later. The **Project instructions** setting in `/config` lets you have Claude read both files, or only `CLAUDE.md`. Some sessions can't read `AGENTS.md`; for those, import it from a `CLAUDE.md` instead.